A math-tutoring app built on the Claude API returns brief hints, but the developer finds that reasoning before each hint drives the spend. Her first idea is to squeeze the overall output limit.

The control for shorter reasoning is the effort parameter, set as `output_config.effort` on models that expose it. Effort scales thinking and tool-call depth without changing the model. On models where thinking is always on, it is the main control over thinking spend. `max_tokens` is the wrong tool, because the model never sees that cap and reaching it only cuts the response off.

Effort trades capability for cost, so she should compare levels on her evaluation set, including a hard problem. Requests stay byte-identical except for `output_config.effort`, and use only levels the model accepts with her `thinking` setting. Each level gets its own session, since changing top-level effort mid-session invalidates the cache.